A podcast-transcript summarizer on the Claude API has been live for months. Its organization has just had logging of Anthropic staff views enabled, and the developer must choose a "records start here" date for an internal dashboard.

The feature is Access Transparency, and it applies from the time it is enabled for an organization or workspace. There might be a delay of up to 2 hours between enabling it and content being covered. Content already in the retention window at enablement might also generate `anthropic_access` events on the Compliance API Activity Feed when accessed, but Anthropic does not guarantee coverage for content written before enablement.

He should use the enablement date as the start of reliable coverage and note the possible 2-hour delay. An event about an older transcript does not show that all older content is covered.